**Three kinds of things to offer Claude**

An engineer at a publishing house lists what her Claude-based editing assistant needs: a way to change manuscripts, a way to view the house style guide, and a polished set of instructions for formatting a chapter. She suspects these are different kinds of things and wants a structure for them.

The Model Context Protocol (MCP), which connects Claude to external services and data sources, supplies one. It has three core primitives: tools, resources and prompts. MCP servers expose them, and MCP clients consume them.

Her list maps onto all three. Editing a manuscript becomes a tool. The style guide becomes a resource, since resources expose read-only data. The formatting instructions become a prompt, which is a pre-crafted instruction for a common workflow. She defines the three in an MCP server with the MCP Python SDK and builds a client to use them.